**`organization_id` in the EFS Terraform: is that my AWS org ID? And any rules for the bucket name?**

It is the Anthropic organization id, not your AWS Organizations id. In the Terraform file that builds the S3 bucket for Enterprise Frontier Safeguards (EFS) on Claude Platform, copy `organization_id` exactly from the Claude Console or exactly as you were given it. If the value differs, Anthropic cannot use the IAM roles that the file creates.

`bucket_name` takes 3 to 63 characters, limited to lower-case letters, digits and hyphens, with a letter or digit at each end. The validation pattern is:

```hcl
"^[a-z0-9][a-z0-9-]{1,61}[a-z0-9]$"
```

Use the name you entered in the Claude Console, if you entered one. When another company registers the bucket for you, use the name you gave that company.